**Q: Our OpenTelemetry collector listens on a public IP at port 8443. I assume I can put that straight into `endpoint_url` on `anthropic_beta_telemetry_destination`?**

No, both parts break the rules. In the Anthropic Terraform provider, `endpoint_url` is the base URL of your collector's OTLP/HTTP endpoint, and it must name a hostname, not an IP address. If you give a port at all, it must be 443.

The other constraints are these: the scheme must be `https`, the URL must not contain a query string, a fragment, or a username and password, and the whole thing can be at most 2,048 characters. A value such as `https://gateway.example.com` fits. For your setup, the collector needs to be reachable by hostname over `https` on port 443.